`inferenceFoundryBaseUrl`, the Claude Desktop on 3P key for a gateway or proxy in front of Microsoft Foundry, is origin-pinned. When a bootstrap server delivers the URL, it must share the origin of `bootstrapUrl`, or Claude Desktop drops it. Setting `bootstrapOidc` lifts this limit. The rule does not apply to a value set in an MDM profile, the local configuration file or the Enterprise Admin Console.